An instructional designer builds an agent that walks through online course pages. It should click buttons, but he does not want it dragging lesson cards around or using the right mouse button, and a plea in the prompt feels too loose.

The browser toolset in the Claude API's beta Messages endpoint fits. Declared as one `tools[]` entry with `type: "browser_toolset_20260801"`, it takes an optional `configs` object of overrides keyed by member (action) name. Members disabled through `configs` are removed from the schema that the model is served.

The mouse members that accept overrides include `left_click`, `left_click_drag`, `left_mouse_down`, `left_mouse_up`, `middle_click`, `right_click`, `double_click`, `triple_click`, `mouse_move` and `hover`. The designer's overrides go under `left_click_drag` and `right_click`, whose types are `BetaBrowserLeftClickDragConfig` and `BetaBrowserRightClickConfig`. Mouse members without a key keep their defaults.